# How to Move from Discovery to a Tailored Proposal with investment-proposal

The `investment-proposal` skill in Anthropic's anthropics/financial-services repository gives Claude a four-step workflow: prospect context, proposal structure, customization and output. This guide follows the facts about a prospect through the first three steps.

**Collect the context.** The skill tells Claude to gather eight things:

1. The prospect's name and household details.
2. The current situation: whether the prospect has an advisor or is self-directed, and what prompted the meeting.
3. Assets: estimated AUM (assets under management), account types and, if shared, current holdings.
4. Goals.
5. Risk tolerance: conservative, moderate, aggressive or a questionnaire score.
6. Constraints: ESG (environmental, social and governance) preferences, concentrated stock and illiquidity needs.
7. Fee sensitivity, meaning what the prospect pays now.
8. Competition, meaning who else the prospect is considering.

**Write the opening sections.** "About Our Firm" presents the firm's overview, history and AUM, its investment philosophy in plain English, team bios relevant to this client and the client service model. "Understanding Your Needs" restates the prospect's goals and concerns to show that the advisor listened. It also lists the key planning considerations identified in discovery and describes what success looks like for the prospect.

**Customize.** The tone should match the person, whether a corporate executive, a small business owner or a retiree. A concentrated stock position is addressed directly. When the prospect is comparing the firm to robo-advisors, the proposal emphasizes the value of planning and the relationship. When the prospect is price-sensitive, it leads with total value and outcomes rather than fees alone.